**How Claude Meetings usage is labeled**

Claude Meetings usage does not all fall under one product label in the legacy per-user cost report for Claude Enterprise (`/v1/organizations/analytics/user_cost_report`). When Claude uses a member's connectors during a meeting, for example, it counts as that member's own usage. Part of the work run on the organization's behalf appears as `claude_code`, including work done before the organization's reports started showing the dedicated value. That dedicated `product` value, for work Claude Meetings runs for the organization rather than a user account, is `claude_meetings`.